Priya had just been handed a half-working Zoom integration by a contractor who left last week. Meeting notifications sometimes failed to reach her company's server, and she wanted a quick list of likely culprits before she spent a day tracing code.

Anthropic's knowledge-work-plugins GitHub repository has a Zoom plugin in its partner-built folder, and that plugin ships a "Webhooks 5-Minute Preflight Runbook" at `skills/webhooks/RUNBOOK.md`. It is meant to be used before deep debugging, because it catches common webhook failures quickly.

Priya wondered whether every skill had to contain such a file. It does not. The runbook calls itself a recommended operational convention, not a required skill file. The standard entrypoint for an agent skill is `SKILL.md`, which the runbook also describes as a navigation convention for larger skill docs.